A `ui.render` hook filtered with `{ component: 'Spinner' }` runs each time Claude Code draws the spinner. Hooks are the event handlers of a mod, a plugin that runs inside Claude Code. This JavaScript hook keeps the built-in spinner and adds text after its word through the `suffix` prop:

```javascript
let calls = 0 // a tool.call hook in the same file adds to this

export function register(on) {
  on('ui.render', { component: 'Spinner' }, async ($, e, next) => {
    return next({ ...e, props: { ...e.props, suffix: ' · tool calls: ' + calls + '…' } })
  })
}
```

With `calls` at 3, the line reads `Thinking · tool calls: 3…`.